**A second sign-in for the Entra administrator**

Kwame already granted tenant consent for Claude's Microsoft 365 connector. While setting up Claude to recognize the labels his publishing company applies to documents, he is asked to sign in again, and he wonders whether this login opens his mailbox.

It doesn't. Connecting a tenant for sensitivity labels is a separate sign-in for a Microsoft Entra administrator. It uses four permissions: `openid`, `profile`, `User.Read`, and `SensitivityLabel.Read`. They serve two purposes, which are checking the administrator's role and reading the tenant's list of labels. This sign-in doesn't read files or email.

Kwame also has nothing extra to grant for everyday use. The label checks that the connector performs itself need no permissions beyond the ones already in its permissions list.